Whether a failed dependency brings down a workflow run depends partly on the workflow, the program an agent wrote to run many agents in Claude Managed Agents (beta). Say credentials fail for one agent and its thread fails as a result. If the workflow lets that thread failure end the run, the run finishes with the error type `program_error`. The dependency failure itself, whether in the model, an MCP server, credentials or billing, shows up on the failing thread's stream and is not a run ending on its own. That event is `session.error`.